**Decision guide: choices inside the Claude Cookbooks `add-registry` command**

The `add-registry` command in the Claude Cookbooks repository tells Claude how to add a notebook to `registry.yaml`. Several of its instructions involve a choice, and this guide sets out each one.

**Which title should the entry have?** Claude may take it from the notebook's first heading or create a concise, descriptive title.

**How long should the description be?** One or two sentences totalling roughly 15-20 words, centred on what the user will learn or build.

**What does a new author's record contain?** The record goes in `authors.yaml` under the author's GitHub username. Its `name` field holds the full display name. Its `website` field can hold either a GitHub profile URL or a personal website. For `avatar`, the default is `https://github.com/<username>.png`.

**When may Claude change a file?** After the user approves. If the author is new, Claude first presents the proposed `authors.yaml` entry for review and adds it following approval. It then presents the proposed `registry.yaml` entry and, once the user approves that too, writes it with the Edit tool.

**Where in `registry.yaml` does the entry go?** Claude is told to keep the file in alphabetical order by path, meaning the notebook's location relative to the repository root. If the ordering is unclear, the fallback is to append the entry to the end of the file.